**Q: I use "Ask every time" for my Claude saved logins, so my password never touches Anthropic's servers, correct? And is it used for training?**

The first assumption is wrong for the cloud browser. That browser runs on Anthropic's servers, so when Claude signs in with it, your password is entered there. This holds for both permission modes: "Ask every time," where you approve each sign-in with your passkey, and "Always allow," where Claude can sign in without asking.

On training, the answer is no. Anthropic doesn't use saved passwords to train its models. Saved logins are a beta feature rolling out gradually on Pro, Max, and Ultra plans in the US.